A freight broker's quoting bot was prototyped on Claude Opus 5.6 through the Claude API. Production will run on Amazon Bedrock, and the team still wants quick replies to "where is my shipment" and careful work on multi-leg routes.

That behavior is adaptive thinking: Claude decides for each request whether to think and how much. On Amazon Bedrock it is available through the Messages API on these models:

- Claude Fable 5.1 and 5
- Claude Mythos 5.1 and 5
- Claude Opus 5.5, 5, 4.8 and 4.7
- Claude Sonnet 5.5 and 5
- Claude Haiku 5.5

Claude Opus 5.6 isn't on that list, so the team needs a listed model such as Claude Opus 5.5. Amazon Bedrock (bedrock-runtime) is a separate entry with its own list, which does include Claude Opus 5.6. Setting `thinking` to `{"type": "adaptive"}` requests the mode.